On a Saturday morning, the booking assistant for a bike-rental shop stops answering. Jonas, the freelance developer who built it on the Claude API, opens the playground in the Claude Console to try a test prompt and finds that he can't use it either. Nothing in his code has changed.

The credit balance is worth checking, because an empty one produces exactly this pair of symptoms. A Claude Console organization that pays with prepaid usage credits and runs out of them can no longer call the Claude API or use the playground until it adds more. The balance appears on the Billing page (platform.claude.com/spending/billing). If it is exhausted, someone with an Admin or Billing role clicks "Buy credits" there, enters an amount and confirms. Purchased credits are available immediately.